Wondr Health is a digital health startup based in North America. It runs a behavior-based weight management program that reaches people through their workplace, since it is offered to employees as part of their employer-sponsored benefits plan. Three elements make up the program: a structured curriculum, human coaches and accountability tools, which together aim to make lasting change possible for participants. Anthropic profiled the company in a Claude Platform customer case study.